**Five mistaken assumptions about Plugins API uploads**

Each belief below leads to a bug in automation built on the Claude Platform Plugins API.

**"A duplicate version can be cleaned up."** A single version cannot be deleted, and no endpoint takes an `Idempotency-Key`. Establish whether a failed upload was stored before repeating it, using a key that has a read scope plus `write:plugins`.

**"Every client can turn retries off."** SDK clients can: set `max_retries` to `0` (`maxRetries` in TypeScript and PHP, `.maxRetries()` in Java, `MaxRetries` in C#, `option.WithMaxRetries()` in Go). The `ant` CLI has no such option.

**"The API uploads to any plugin in a `manual` marketplace."** Organization-owned plugins there accept uploads, with members at risk of losing an unpinned one. Member-owned plugins get versions only from their owner, in claude.ai.

**"`x-should-retry: false` forbids another upload."** After a first `registration_pending` error (files stored, skills not fully registered with claude.ai), upload the same files again despite that header, even while the first scan is `processing`. Continue with the version in the successful response. The extra identical version is normally served at once, so content scanning can take the plugin from members.

**"A field confirms that skills are registered."** None does, and other upload failures can also leave registration incomplete. When members cannot use the skills, rule out the scan and the installation settings first. An unpinned plugin then needs the re-upload above. A pinned plugin, whose served version was chosen with `served_version_id`, needs a new version and `served_version_id` set to it. While pinned, an upload alone registers nothing, and neither does setting the version already served.